A materials planner is tired of tools that tell her records don't match and leave her to work out why. The `data-consolidate` skill in Claude for Manufacturing handles this with an approval gate: "Propose the fix; never apply it silently."

For every mismatch class, which is a category of keys that failed to join, Claude is told to produce the correction rather than a count. The skill's example reads: "37 records match if the `Rev 2` suffix is stripped; apply?" Where a class has no automatic fix, Claude must say so explicitly. Either the proposal or that statement is always shown, and applying a fix always needs an explicit yes.

The skill explains that a flagged mismatch with neither a proposed fix nor a stated reason is work handed back to the user, which is the thing it exists to stop.